**Stored gateway credentials and `CLAUDE_CONFIG_DIR`**

`CLAUDE_CONFIG_DIR`, together with the operating system account, determines which stored credentials a Claude Code session reads: credentials are kept per account and per directory. After a developer signs in to a Claude apps gateway, every session that starts later and reads those same credentials uses the gateway session. That includes `claude -p` runs and Agent SDK sessions, and Claude Code applies the gateway policy to each of them.